**Claude Code MCP servers and cloud routines**

Cloud routines cannot have MCP servers attached when those servers are configured in Claude Code. Before August 28, 2026, a user who ran into this limit saw only the short text "No MCP connectors", with no reason given. Claude Code 2.1.251 replaced that text with an explanation of the restriction, and the command that displayed it was `/schedule`.